# Design note: what sets Claude Code work in motion

Automation with Claude Code can be organized by its trigger, meaning the thing that causes Claude to begin. Four options cover different triggers, and they also differ in where Claude runs.

**An outside event.** Channels deliver events from chat apps, for example Discord or Telegram, or from your own servers into a session. They suit reactions to things like a chat message or a CI failure. One constraint shapes the design: with Channels, Claude runs on your machine in the CLI. Setup is a channel plugin that you install or one that you build.

**The clock.** Scheduled tasks repeat a prompt at a frequency that you pick, such as a daily review. The CLI, Desktop and the cloud can each host them, so the location is a separate decision from the timing.

**The pipeline.** When the work belongs in continuous integration (CI), the GitHub Actions integration runs Claude inside that pipeline. GitLab users get the equivalent through the GitLab CI/CD integration. This differs from a channel that reports a CI failure: there the event travels to a session on your machine, while here Claude works in the pipeline itself.

**A conversation.** Projects suits a body of work that spans many cloud sessions. You hold a single conversation, and Claude coordinates those sessions and reports back to you there.

A design can therefore be checked with two questions: which of these triggers matches the need, and whether the place where Claude would run (your machine, the pipeline or the cloud) is the one you intend.